**Letting Anthropic pick the fallback model**

A two-person team behind a home networking helper has no time to evaluate which model should take over a refused question about router security. They want a sensible choice made for them.

Server-side fallback, a Messages API beta on Claude Platform, offers that through a single value. With `fallbacks="default"`, the API retries a refused request on the model that Anthropic recommends for the refusal's category. In the Python SDK:

```python
client = anthropic.Anthropic()

response = client.beta.messages.create(
    model="claude-opus-5-6",
    max_tokens=1024,
    fallbacks="default",
    messages=[{"role": "user", "content": "How do I lock down my router's admin page?"}],
    betas=["server-side-fallback-2026-07-01"],
)
print(response.model)
```

Some refusals still come through: a category with no recommended model stays refused. The helper should keep a path for responses whose `stop_reason` is `refusal`.